**What does a Claude Messages API response look like on the turn where automatic summarization kicks in?**

With threshold compaction (beta `compact-2026-01-12`, enabled by a `compact_20260112` edit), the API summarizes older context once input tokens reach your trigger. The summary comes back as its own content block, typed `compaction`, at the very start of the assistant response. Its `content` field holds the summary text. In this sample output, an ordinary `text` block comes after it:

```json
{
  "content": [
    {
      "type": "compaction",
      "content": "Summary of the conversation: The user requested help building a web scraper..."
    },
    {
      "type": "text",
      "text": "Based on our conversation so far..."
    }
  ]
}
```

If no summary was generated, that `content` field is `null` and nothing was compacted.